**Q: Staring at the deploy config for a Claude for commerce merchant agent, and I don't know how the model name should be written. Guess, or is it documented?**

Don't guess. The Claude for commerce repository (https://github.com/anthropics/commerce-agents), home of Anthropic's open-source shopping and merchant agent blueprint, includes a deployment guide that shows which model ID format is expected. The same guide shows where each runtime path (Messages API, Claude Agent SDK, or Claude Managed Agents) selects its platform.

Check both points together before you deploy. The Messages API and Agent SDK runtimes can target the Claude API, Amazon Bedrock, Claude Models on Google Cloud (Google managed), Microsoft Foundry, or your own gateway, while the Managed Agents path runs on the Claude API.